An end customer of a product-recommendation tool might ask for something unrelated, or Claude might return something beyond the task. In a non-promptable offering, one with limits the product enforces, anything outside the task should be declined. A lightweight model does the checking on both incoming messages and Claude's responses, and "Mitigate jailbreaks and prompt injections" explains how to check the incoming ones. The guardrail's name is "Screen requests and replies."